**`GET /sobjects` and `GET /recent` in the Salesforce REST API**

`GET /sobjects` is the global describe of the Salesforce REST API. An sObject is a Salesforce object type, such as Account, and this call returns the names, labels and flags of all of them. `GET /recent` answers a different question: it lists the records that the authenticated user has recently viewed, and it accepts a `limit` parameter. Both paths sit under `/services/data/vXX.0/` and are listed among the discovery endpoints in the salesforce plugin of Anthropic's claude-tag-plugins repository.

```
GET /services/data/v66.0/sobjects
GET /services/data/v66.0/recent?limit=10
```